**If I move our cached-prompt workload into a Claude API batch, should I strip the caching out first so the two discounts don't conflict?**

Leave it in, because the discounts stack. Batch processing takes 50% off every token in the request, and that includes the tokens written to the prompt cache and the tokens read from it. Prompt caching therefore keeps lowering your cost inside a batch. One caution applies when you forecast the savings: requests in a batch can run concurrently, and cache hits among those concurrent requests are best-effort rather than guaranteed. Some requests that share a cached prefix may still miss, so don't budget as if every one of them will be a cache read.